Users of a garden-planning app request year-round planting guides, close the app when a guide pauses, and tap "finish" over breakfast. The developer asks whether that overnight pause changes anything about retention under zero data retention (ZDR).

The pause comes from Resumable Messages, a beta feature of the Claude API that lets one assistant turn span several requests. Under ZDR, a pause adds no retention. The reason is that the client holds the resumption token, the value that the API returns when it pauses a turn. The data retention requirements of the model in use still apply.

Holding the token gives the app some bookkeeping. To resume later, it keeps the request, the complete blocks, the latest `container` ID if there is one, and the last token, which expires after 24 hours. It also keeps any incomplete text in case it must continue without a token.